The Chief of Staff breakout of Anthropic's agent-sdk-workshop supplies its agent with mock data in three groups. The calendar holds the next few days of meetings, with context-rich notes. The documents are board pre-read questions, a draft of Q1 priorities, and account notes for an upcoming customer call. The knowledge base contains the executive's communication preferences, board protocol and email templates.